Mei, a data engineer, opens the log file that her GitHub workflow produced after Claude ran. She wants Claude's final answer and cannot tell where in the JSON it sits.

That file is the execution log of the Claude Code Base Action, the GitHub Action that runs Claude Code in a workflow. Its path comes from the `execution_file` output. The log is a JSON array of top-level events written by the SDK, and each event has a `type` field.

Two types matter for Mei. An event with `type` `'result'` holds the final answer as a string in its `result` field. An event with `type` `'assistant'` nests its text deeper, under `message.content`, in blocks whose `type` is `'text'`. The README's script tests for each like this:

```js
entry?.type === 'result' && typeof entry.result === 'string'

entry.message.content
  .filter((block) => block?.type === 'text' && typeof block.text === 'string')
```